**Capability restriction messages (Claude Enterprise)**

A restricted capability, meaning a built-in feature such as chat or web search, appears greyed out or hidden on Claude Enterprise plans. The accompanying message depends on the reason. "This feature is disabled for your organization." shows when the feature is off at the organization level. "Contact your admin to request access to this feature." shows when the member's custom roles don't grant it. A member whose roles grant no product access lands on their settings page at sign-in, with no products available.